**My job has several stages: pull figures from a PDF, build a spreadsheet, then make slides. Must I cram all of that into one Agent Skill?**

You don't have to. Agent Skills are modular, and they can be combined for complex, multistep tasks. Anthropic provides pre-built Skills for PDF, Excel, and PowerPoint work, which line up with your three stages. Once Skills are available in your environment, Claude uses them automatically when they are relevant to the request.

If the job also depends on your own domain's rules, add a custom Skill that holds them. Skills tailor Claude's capabilities to domain-specific tasks by supplying workflows, context, and best practices, which turns a general-purpose agent into a specialist.